`decode` is an optional field on a `mask` entry in Claude Code's `sandbox.credentials.envVars` setting, and its value is the string `"jwt"`. Claude Code verifies that the variable's whole value is a JSON Web Token (JWT), then replaces it with a structurally valid fake token that code can still decode. A value that fails verification passes through unmasked, with a warning. `decode` can't share an entry with `extract`.

```json
{ "name": "SERVICE_JWT", "mode": "mask", "decode": "jwt" }
```